A nonprofit's program director wants his staff working alongside AI, but he keeps postponing it while he drafts an organization-wide plan. He would like to know what a sensible first move looks like.

Slack Chief Product Officer Jaime DeLanghe's advice for building an effective human-agent team, a team in which people and AI agents share the work, was to start soon but start small. Anthropic's article about how Slack builds such teams lays out the steps: bring a group of people into a shared channel with Claude, give them the same set of resources, and let them work.

The article adds that if Slack's experience is any guide, what the group builds will spread on its own. The director can therefore pick one group now, set up a shared channel with Claude, hand everyone the same materials, and step back.